**Why a text generator asks for token rights**

While trimming permissions for a greeting-card verse generator, a developer finds two AWS Security Token Service (STS) entries on its role. The code never requests tokens, so they look like leftovers to delete.

They have to stay. When the app calls Claude Platform on AWS, the platform's gateway calls STS as the app's own principal, obtains a JWT (a signed identity token), and forwards that JWT to Anthropic. Because the STS call runs under the caller's identity, the caller must be allowed `sts:GetWebIdentityToken` and `sts:TagGetWebIdentityToken`. The requirement covers every principal that calls the API, whether it signs requests with SigV4 or presents an API key. Removing either action makes requests fail with a 403 `permission_error` that names the denied action, even if `aws-external-anthropic:CreateInference` is still granted.